The Advanced tier of baseline establishment in Anthropic's Zero Trust for AI agents guide is described as continuous baseline refinement with drift detection. A baseline here is the picture of an agent's normal behavior. At this tier, the highest of the guide's three, baselines are updated as agent behavior legitimately evolves, gradual drift that might indicate slow poisoning attacks is detected, and alerts fire on both sudden anomalies and gradual divergence.